**The `DeletedPlugin` object**

`DeletedPlugin` is the object that the Delete Plugin endpoint (`DELETE /v1/organizations/plugins/{plugin_id}`) returns with HTTP 200 after a successful deletion. The endpoint is part of the Plugins API for Claude Enterprise organizations. The object has three fields: `type`, which is always `plugin_deleted`; `plugin_id`, the deleted Plugin's ID; and the deprecated `id`, which holds the same value as `plugin_id`.

```json
{
  "id": "plugin_01JyHfbRkZvD1gW7oTqXc3Ne",
  "plugin_id": "plugin_01JyHfbRkZvD1gW7oTqXc3Ne",
  "type": "plugin_deleted"
}
```